How does a Messages API request on the Claude API tell Claude which Agent Skills it has? Two pieces are needed. One is the code execution tool, required because its container hosts the Skills while they run. The other is a list naming every Skill by `type` and `skill_id`, with no difference in form between a Skill that Anthropic built and one your team uploaded. That list goes in `container.skills`.